A freelance developer was about to hand a booking API over to a client. She wanted to know whether her code had security flaws, whether the running service could be broken into, and how to repair whatever turned up.

All three needs map to abilities of the AWS Agents for DevSecOps plugin for Claude Code. It can scan source code for vulnerabilities. It can run penetration tests, which are simulated attacks, against live endpoints. It can also apply auto-generated fixes.

The scan examines the code itself, while the penetration test targets a running endpoint, so the two requests are worded differently. After installing the plugin and configuring AWS credentials, she could type "Scan this directory for security vulnerabilities" for the first and "Run a pentest against my staging endpoint" for the second. Both are example prompts from the plugin's listing.